**When the same command starts giving different results**

A QA lead, Daniela, notices that the lint step her agent runs flags different things than it did a few months ago, although nobody edited the instructions. The command names the linter with no version at all.

Those instructions live in an Agent Skill, whose `SKILL.md` file calls the linter as a one-off command, meaning an existing package invoked directly without a bundled script. Such commands should pin the tool's version so that they behave the same over time. Daniela changes the call to use `npx eslint@9.0.0`.

Other runners have their own pinning syntax:

```bash
uvx ruff@0.8.0 check .
pipx run 'black==24.10.0' .
go run golang.org/x/tools/cmd/goimports@v0.28.0 .
```

Each line names the version of the tool that the agent should run.